**`prompt.id`, `workspace.host_paths` and other event-only attributes**

`prompt.id` is a UUID on Claude Code's OpenTelemetry events that correlates a user prompt with all subsequent events until Claude Code clears or replaces it. `workspace.host_paths` is a string array of the host workspace directories selected in the desktop app. These two, along with `workflow.run_id`, `workflow.name`, `agent_id` and `parent_agent_id`, are attached only to events. Claude Code never attaches them to metrics, because they would cause unbounded cardinality.